A target that stays out of reach under the current cost and quality restrictions leads to a report, not to a quiet change of rules. The developer of the Claude application sees the gain available from easing each restriction: a measurement if the budget covered one, otherwise a figure marked as an estimate. Whether to ease anything is then up to them. This is how `/claude-api latency-optimize` handles limits that conflict with a target.